**Where should a fund finance team try Claude first?**

Anthropic's guide "The AI investment firm" suggests two starting points in fund finance. One is the month-end close. The other is a shadow calculation of net asset value (NAV), meaning the firm computes its own NAV and checks it against the figure from the fund administrator. In the guide's description, the close involves Claude working through the team's checklist and preparing items such as accruals and draft journal entries for review. The NAV check involves code reconciling positions, prices, accruals, and fees against the administrator's number, with agents proposing a root cause for each break.